dd-meeting-prep, a skill in Anthropic's anthropics/financial-services repository, delivers a one-page meeting prep document with six numbered parts. Meeting logistics states who, when, where and duration. Objectives lists the top 3 things to learn from the meeting. The question list is prioritized and grouped by topic, with the must-ask questions starred. Benchmarks gives key numbers to reference, Red flags gives specific items to probe, and Follow-up items covers what to request after the meeting.